**Which redirect URI and account type does a self-owned Outlook app need?**

The redirect URI `brk-multihub://pivot.claude.ai` belongs on a Single-page application platform, added under Authentication. "Allow public client flows", found in Advanced settings, must be switched to Yes. The account type to pick when creating the registration is "Accounts in this organizational directory only". Together these values describe the single-tenant app that an organization creates under App registrations in the Entra admin center when it wants Claude for Outlook to run on its own Entra application rather than Anthropic's multi-tenant one.